**`CLAUDE_CODE_PLUGIN_CACHE_DIR` and the plugins root**

`CLAUDE_CODE_PLUGIN_CACHE_DIR` changes the plugins root, the directory where Claude Code keeps plugin files and state records. Without it, the root is `~/.claude/plugins`. Two folders don't follow the setting and always remain under `~/.claude/plugins`. One is `synced/`, which holds the plugins Claude Code synced from your claude.ai account. The other is `.trash/`, which holds plugins that the claude.ai sync removed, for example after you turn a plugin off on claude.ai or stop syncing.